A dental practice network is piloting Claude to summarize associate dentists' employment contracts. Its developer asked three partners to rate one summary from one to ten and received a four, a seven and a nine.

That spread is normal. Judging summary quality is notoriously hard: clear-cut objective metrics are often missing, and each reader values different things. The remedy on Claude Platform is to settle success criteria before building, meaning the named qualities each summary is checked against. Six are suggested for legal summarization with Claude:

1. Factual correctness
2. Legal precision
3. Conciseness
4. Consistency
5. Readability
6. Bias and fairness

The developer swaps the single score for six separate questions. When the partners disagree next time, the form shows whether the dispute is about a wrong date, a misused term or excess length.